Amazon Bedrock (bedrock-runtime) provides keep-tail compaction in beta through the InvokeModel API. Keep-tail compaction summarizes the older turns of a conversation with Claude and sends the most recent turns after the summary block, word for word. The feature needs the beta `compact-2026-09-04`, and on this platform you send that beta in the request body of the InvokeModel call.